"We used 4,250 of something last month. Is that a lot?" The owner of a dog-training advice app forwards this question to her freelance developer, along with the AWS bill for Claude Platform on AWS.

The something is Claude Consumption Units (CCUs), the unit used for invoicing on marketplace platforms such as Claude Platform on AWS and Claude in Microsoft Foundry. One CCU is fixed at $0.01 USD, so one hundred CCUs stand for $1.00 USD of fees owed. Dividing by 100 gives the answer: 4,250 CCUs equal $42.50, before tax.

Those fees are calculated at the prices in the API section of the Claude pricing page (claude.com/pricing#api), after any discounts have been applied. The developer shouldn't subtract a negotiated discount from the $42.50, because the CCU count already reflects it.